A ski-wax and outdoor-gear review site saved its research agent weeks ago, and it ran well. After an administrator edited the server configuration, each new session with that agent fails with a `400` error, and so does an attempt to save a small edit to it.

Self-hosted Claude Managed Agents compares an agent's web tools with the server's `web_tools` settings at two moments: when the agent is saved and when a session starts with it. Both requests return `400` for as long as the two disagree, so retrying doesn't help.

The team can close the gap from either direction. The developer can edit the agent so that it fits the current `web_tools` settings, or the administrator can change those settings to permit what the agent asks for. The end of the error message shows what the mismatch is.